Reviewing a colleague's pull request, a backend engineer at a tutoring company sees permission strings such as `recording:read:master` and cannot tell what they allow. He wants a way to read them without looking each one up.

These are Zoom Classic OAuth scopes, the older of Zoom's two styles of permission string. The scopes architecture guide in the Zoom plugin (Anthropic's knowledge-work-plugins repository) gives their format:

```
{resource}:{action}:{level}
```

The resource is the thing touched, the action is the operation, and the level says how far the access reaches. By that pattern, `meeting:read` has no level and reads the user's own meetings. `meeting:write:admin` creates or updates meetings for all users in the account. The string in the pull request, `recording:read:master`, reads recordings across all sub-accounts, which is the widest reach of the three examples.